Ingrid, a backend developer at a travel agency, must give an agent a token for a booking system. She doesn't want that token left in any file that Terraform writes.

The Anthropic Terraform provider marks such arguments with a suffix. Arguments that end in `_wo`, such as vault credential secrets, are write-only and are never stored in state. Setting them needs Terraform 1.11 or later.

That covers state, but not a saved plan. A saved plan still contains any secret that is written in the configuration or passed through an ordinary variable. The provider's docs therefore say to pass secrets through variables declared with `ephemeral = true`.

Ingrid takes both steps. She declares a variable for the token with `ephemeral = true`, and she passes that variable to the vault credential's `_wo` argument instead of typing the token into the file.